`CLAUDE_AX_STARTUP_QUIET_MS` is an environment variable that applies to Claude Code's screen reader mode, the plain linear-text interface. It sets how long Claude Code waits after printing the startup confirmation line, such as `[Screen Reader Mode: on via flag]`, before it draws the first prompt. The variable requires Claude Code v2.1.217 or later.